**`initialize` and other methods under SEP-2243**

An `initialize` request needs only the `Mcp-Method` header under SEP-2243, the Model Context Protocol (MCP) proposal created on 2026-02-04. The same holds for any Streamable HTTP request that does not involve tools, resources or prompts: of the two mirrored headers, `Mcp-Name` is left off.

```http
POST /mcp HTTP/1.1
Content-Type: application/json
Mcp-Method: initialize

{
  "jsonrpc": "2.0",
  "id": 4,
  "method": "initialize",
  "params": {
    "protocolVersion": "2025-06-18",
    "capabilities": {},
    "clientInfo": {
      "name": "ExampleClient",
      "version": "1.0.0"
    }
  }
}
```